**Fallback is set up and has been working for our chat calls, but one Claude request that uses a schema came back refused with no second model tried. Can that happen?**

It can. A Claude API request that includes a schema, as structured outputs and strict tool use do, can receive a refusal with no fallback attempt. A refusal is a response that a safety classifier declined, marked `stop_reason: "refusal"`, and fallback is the retry of that request on another model.

Code that consumes schema-bound results therefore still needs a refusal branch even with fallback configured. Check `stop_reason` before parsing the content, because a refusal holds no answer or only part of one, and throw away partial output.